**I'm hesitant to press "Delete stored reflections" in Claude because I assume it wipes my chat history and goals along with it. Is that right?**

No. That button, at the bottom of the Reflect page where Claude shows your monthly recap, removes only the account's stored recaps. Your chats aren't deleted, and your goals (the check-ins available on Pro, Max and Ultra plans) stay. Ratings and notes you sent as feedback remain too, and so does the record of the time you have Claude open. The deletion itself can't be undone, and it doesn't switch the feature off: with memory on, a new recap may be generated the next time you open the page.